**Q: I've collected a lot of skills in Claude Code. Can I control how much context the list of them takes up, or hide a few without touching their files?**

Three settings deal with this. Two of them shape the skill listing, the list of skills with their descriptions: `skillListingBudgetFraction` reserves more or less context for it, and `skillListingMaxDescChars` caps the length of each skill's description in it.

The third, `skillOverrides`, hides or collapses an individual skill, and you don't have to edit that skill's SKILL.md.

All three are allowed in any Claude Code settings file: user (`~/.claude/settings.json`), project (`.claude/settings.json`), local (`.claude/settings.local.json`), or managed.